The Start usage tier is the minimum for any Claude Console organization linked to an eligible Claude Max, Ultra, or Team plan; linking moves the organization up to at least that tier. The Build tier becomes the minimum when the organization's monthly included API credits are over $200 USD. Max provides $100 USD and Ultra provides exactly $200 USD, so neither passes the threshold, while a Team plan's pooled credit, which can reach $500 USD, can exceed it.